The Model Context Protocol (MCP) is an open standard that connects AI tools to external data sources. Claude Code, Anthropic's agentic coding tool, uses MCP to reach systems outside the codebase. Through it, Claude Code can read design docs stored in Google Drive, update tickets in Jira, pull data from Slack, or work with custom tooling that you have built yourself.